A proxy that relays Claude API streams to a smart-TV app assumes that every content block contains deltas. It hung waiting on a block that opened and closed with nothing between.

That empty block marks a handover in server-side fallback, the beta feature (header `server-side-fallback-2026-07-01`) that retries a refused request on another model inside the same API call. When a request to a supported model such as `claude-opus-5-5` changes hands partway through a stream, the events follow this order:

1. `content_block_stop` closes the block that was open (index 0 in this example).
2. `content_block_start` opens a block of type `fallback` at index 1.
3. `content_block_stop` closes index 1, with no deltas sent for it.
4. `content_block_start` opens a fresh `text` block at index 2.

The proxy should read what it needs from the `fallback` block's start event and move on to the new `text` block.